Finding, duplicating, renaming and deleting elements on a design canvas each have a matching tool name: `find_elements`, `duplicate_elements`, `rename_elements` and `delete_elements`. Two further tools, `get_element_code` and `get_element_tree`, are named for an element's code and the element tree. Together these six make up the element tools of the Wonder plugin, which is listed in the Claude marketplace and lets Claude work on designs that are real code.